`more-gohighlevel-tools` is the general-purpose skill in MakeBox's Invoices & Payments for GoHighLevel plugin, listed in the Claude marketplace. It reads or changes any part of GoHighLevel other than invoices and payments, and it shows everything MakeBox can do there. According to its description, it is the skill to use when no other installed skill fits the request.